**How to run a connected search with the lead-finder skill**

These steps follow the sourcing guide for lead-finder, a skill in Anthropic's Small Business plugin, for the case where Apollo or Clay is connected.

1. **Use whichever tool is connected.** The skill treats Clay as a peer of Apollo, and the connected one runs the search. The approach stays the same with Clay, but the tools have their own names:

```
find-and-enrich-company              (the look-alike companies)
find-and-enrich-contacts-at-company  (the people)
```

2. **State the cost first.** Both are metered, so Claude names the estimated credits before searching.

3. **Filter on the profile dimensions.** For Apollo, the guide gives a rough order of value for this segment: industry and sub-industry; employee count band; location radius from the owner; technologies in use, where that indicates fit; recent hiring activity; and funding or ownership change. Contacts and signals are pulled in the same pass as the filtering.

4. **Search for people by title rather than by name.** For small and medium business (SMB) targets, the decision-maker titles worth searching are owner, president, general manager, operations manager and facilities manager. Titles vary enormously from one trade to another, so Claude checks what the owner's existing contacts are called and searches for those titles.

5. **Aim for 40 to 60 companies.** The guide's reasoning is that a five-hundred-row scrape looks impressive and is then ignored. The owner cannot tell which twenty to start with, and finding out costs more effort than the original manual process did. Forty researched rows, each carrying a reason, get worked.